A todo that is no longer needed should vanish from a progress display instead of lingering with a stale status. In a Python Agent SDK tracker, removal is done with `self.tasks.pop(task_id, None)`, followed by a fresh render. Ordinary changes work differently: the tracker looks the task up, skips IDs it has no record of, and replaces `status` and `activeForm` (the in-progress label) only if the call supplies them. In a session with the task-tracking tools, the signal for removal is `status: "deleted"` in a `TaskUpdate` call.

```python
if block.input.get("status") == "deleted":
    self.tasks.pop(task_id, None)
    self.display_progress()
    return
```